**Investigating agent errors in the Claude Console (Claude Platform on AWS)**

When Claude Managed Agents in a Claude Platform on AWS workspace seem to fail more often, the Claude Console offers three levels of detail. Error rates, session counts, and active time across the workspace's agents appear on **Agents overview**. Session analytics for one agent are in its **Observability** tab. The sessions themselves and their event history are on **Sessions**. Note that the **Observability** tab, and everything on **Agents overview** except the agent list, bypass IAM action checks.